**Q: I inherited an old script that builds prompts with `anthropic.HUMAN_PROMPT` and `anthropic.AI_PROMPT`, then calls `client.completions.create()`. Will it survive an upgrade to v1 of the Python SDK?**

It won't run as written. Version 1 of the Anthropic Python SDK removed the legacy Text Completions API. That takes out `client.completions.create()`, which called the `/v1/complete` endpoint, the types `Completion` and `CompletionCreateParams`, and both prompt constants, `anthropic.HUMAN_PROMPT` and `anthropic.AI_PROMPT`. The constants have no replacement.

Port the script to the Messages API, which the SDK exposes as `client.messages.create()`. Every current model is served through the Messages API, and it has been the recommended interface since 2023. A type checker such as `pyright` or `mypy` helps as a checklist, since it flags almost all of the v1 removals as errors.